An automated test for a museum ticketing bot fails on some runs. It asserts that every response following a tool result contains reasoning, yet Claude Opus 5.6 reasons after a sold-out notice and moves straight ahead after a plain list of opening hours. The developer suspects a bug.

The test's assumption is at fault. Thinking between tool calls, called interleaved thinking, is part of adaptive thinking, so Claude determines when a result needs more thought. Claude often skips thinking when the next call is obvious. The test should accept responses with or without a thinking block. When the bot moves on too fast, the developer can raise effort or add a line to the system prompt:

```text
After each tool result, reflect on what it shows and plan your next step before you act.
```

Claude Opus 4.5 and Claude Haiku 4.5 interleave only through the deprecated extended thinking and a beta.